A permission on a prefix such as `slab/` reaches a second location for some of the IAM roles in customer-owned storage on Amazon S3, a feature of Enterprise Frontier Safeguards (beta). The roles concerned are `ingest`, `read`, `maintenance`, `media-erasure`, and `verify`. Both the bucket policy and the lifecycle rules extend to the second location too. It is the same prefix placed under `safeguards-data/`, so a role's access to `slab/` also applies to `safeguards-data/slab/`.